**What you supply and what Anthropic fills in on an endpoint**

Three values on an organization webhook endpoint, a beta feature of the Claude API, come from Anthropic: the identifier with the `wep_` prefix (`id`), the creation time (`created_at`) and the time of the last change (`updated_at`). A label and a description can be added or left out, because `name` and `description` exist only for the organization's own use. The subscription list can't be empty when the endpoint is created. One or more event type strings must appear in `enabled_events`.